# Decision guide: does the Landbot plugin match the project?

A team that is considering the Landbot plugin from the Claude Marketplace can test the fit with four questions, each answered from the plugin's listing.

**1. Where will the conversations take place?** The listing names two channels, "on your site and on WhatsApp". A project aimed at website visitors, at WhatsApp users or at both matches that description.

**2. What job should the bot do?** Three tasks are given for the AI agents and chatbots: answering customer questions, booking meetings and qualifying leads (sorting out which prospective customers merit a follow-up). A team that wants a WhatsApp chatbot to answer customer questions, or an agent on its website to book meetings, is asking for something that the listing describes.

**3. How does the team want to build it?** With this plugin, the building and the publishing are both done from a coding agent, an AI assistant that performs software work on request. The agents and chatbots themselves are created in Landbot. The plugin suits a team that wants to use Landbot and to drive it from its coding agent.

**4. Who makes it?** The plugin's maker is Landbot itself, and its Claude Marketplace entry carries the label "Anthropic verified".